Reading a draft review of withheld documents, a new associate sees bracketed tags and needs to know what each asks of her. The privilege-log-review skill in Anthropic's claude-for-legal litigation-legal plugin uses three markers in its output:

- `[VERIFY: factual assertion about document/custodian/date]`
- `[UNCERTAIN: close privilege call / waiver scope / doctrine question]`
- `[CITE NEEDED: rule, local variant, or authority supporting a call]`

Each marks a different kind of gap. `[VERIFY]` goes on a factual assertion about a document, its custodian or its date. `[UNCERTAIN]` goes on a close privilege call, the scope of a waiver or a question of doctrine, and the skill keeps it on waiver calls until counsel confirms. `[CITE NEEDED]` shows where a call still needs a rule, local variant or authority to support it.